**Glossary: terms around on-demand compaction**

**On-demand compaction.** A Claude Messages API beta, enabled with `compact-2026-09-04`. The application sends its conversation with `"compaction": {"type": "summarize"}` and receives a summary in place of a reply.

**Compaction block.** The signed block that holds the summary. It goes first in `messages`, in place of the messages it summarizes. Carrying it on later requests brings no further compaction cost.

**Summarization call.** The model call that writes the summary. Billing and rate limits treat it like any other request.

**`usage.iterations`.** The usage list in which the summarization call is reported, as the `compaction` entry. A compaction response shows zero for top-level `input_tokens` and `output_tokens`, because Claude generated no reply. Summing across this list gives what a conversation actually consumed.

**Compaction that keeps recent turns.** A variation on the basic loop that preserves the last turns word for word.

**Compaction in the background.** A second variation, in which the conversation carries on while the summary is written. It can be combined with keeping recent turns.

**Compaction and preserved thinking.** The interaction to account for when an application sends thinking blocks back and uses either variation.

**Threshold compaction.** Compaction at a token threshold, identified as `compact_20260112`. It is a different mechanism from the on-demand kind.

**Message threads.** A feature that on-demand compaction isn't available with. On the Claude API, Claude Platform on AWS and Claude in Microsoft Foundry, a thread accepts one form of threshold compaction.